Can an admin who has just accepted Anthropic's Business Associate Agreement (BAA) in the Claude Console start processing protected health information (PHI) in that same interface? HIPAA readiness does not cover that use. The Console's supported role is administrative, since its settings let an eligible organization enable the arrangement. PHI handled through the Console interface stays uncovered even afterward, while eligible features of the Claude API (`api.anthropic.com`) are what HIPAA readiness applies to.